**Same `doctor` config path on Helm and Compose?**

*I copied the `doctor` command from our Docker Compose MCP tunnel (Claude Enterprise) to use on a Helm install where the client never connects. Can I reuse the `--config` value?*

No, each install type has its own path. On Helm, choose a pod that isn't Ready and run:

```bash
kubectl -n mcp-tunnel exec <pod> -c tunnel-client -- \
  /tunnel-client doctor --config /etc/tunnel-client/config/tunnel-client-config.yaml
```

On Docker Compose, from the install's deployment directory, run:

```bash
docker compose exec tunnel-client /tunnel-client doctor --config /etc/tunnel-client/config.yaml
```

In both cases, fix the check that fails. If the Helm pod's status isn't `Running`, treat it as an unfinished rollout instead, and swap in your install name if it isn't `mcp-tunnel`.